**Q: All of our customers will bring their own encryption key and storage bucket. Do I still have to hook up a bucket of ours to offer EFS on Claude Platform?**

You don't. When every customer holds its own key and bucket, skip step 3 (connecting your bucket) and step 4 (creating the workspace that has EFS on) of the setup for offering Enterprise Frontier Safeguards (EFS). The condition is all customers, so it isn't met if only some of them do. This dependency is why choosing a path is a prerequisite: steps 3 and 4 change with who holds the key and bucket, so settle that decision before you begin. Accepting the terms and checking access still apply.